**I've built a few MCP servers with MCP Apps UIs, and views are piling up across my tools and servers. Is anyone looking at making them reusable?**

The MCP Apps Working Group is. Its charter (initial version 2026-05-21) lists a workstream to address view sprawl across tools and servers, and the direction it names is reusable and independent views. The status is In Progress, with no target date given.

Its champions are @mstoiber-oai (Max Stoiber, OpenAI), @idosal (Ido Salomon) and @liady (Liad Yosef). Since this is work in progress on MCP Apps, the official Model Context Protocol extension for interactive user interfaces, follow the issues and pull requests in `modelcontextprotocol/ext-apps` for its live state.